A volunteer board treasurer at an animal rescue worries that an AI-written grant draft will contain numbers that nobody can trace. He wants to know who does what before the rescue tries it.

The fundraising skills in Claude for Nonprofits, a plugin used in Claude Cowork, divide the work in a set way. The person describes the task and shares the organization's documents. Claude then prepares a draft from them, cites its sources, and says what is missing. The last step belongs to the person, who reviews the draft before using it. For the treasurer, the citations show where each claim came from, so he can check it against the rescue's own files, and Claude's note on what is missing tells him what still has to be supplied.